**Q: Funny situation: Claude opened a terminal window for me, I started another Claude Code session in there, and now I can't find that conversation from my normal terminal. Is it gone?**

Not necessarily. An interactive session started inside another session, such as in a terminal window that Claude opened, doesn't appear in the session picker in terminals you opened yourself. `claude --continue` skips it there too.

You can resume it by ID. Take the session ID from the name of its transcript file, the `.jsonl` file that stores the session locally, and run:

```
claude --resume <session-id>
```

One exception applies: if the session wasn't saved, you can't resume it. To have your next such session appear in the picker, set `CLAUDE_CODE_FORCE_SESSION_PERSISTENCE=1` when you start it.